**Session and message classes of the Zoom Video SDK for Windows**

`IZoomVideoSDKChatMessage` is the chat message class in the Zoom Video SDK for Windows. It heads a "Session & Messages" group of five classes in the API reference bundled with the partner-built Zoom plugin in Anthropic's knowledge-work-plugins repository. `ILiveTranscriptionLanguage` is a transcription language, and `ILiveTranscriptionMessageInfo` is a transcription message. `IZoomVideoSDKSessionDialInNumberInfo` holds dial-in info, and `IZoomVideoSDKPhoneSupportCountryInfo` holds phone country info.